`fallbacks` has two valid forms in server-side fallback, the Claude API beta (`server-side-fallback-2026-07-01`) for retrying refused requests on another model. One is the string `"default"`, and the other is a list with no more than three entries. Each limit has its own 400 `invalid_request_error`. A different string returns the first message below, and a list above the limit returns the second:

```text
fallbacks: Input should be a valid array
```

```text
fallbacks: List should have at most 3 items after validation, not {count}
```